**Keeping a single Compose host serving while its tunnel is changed**

Suppose one Docker Compose host carries a Claude Enterprise MCP tunnel and has to keep accepting requests during a config edit. The ordinary redeploy won't do that, since the host takes nothing new until its open calls have ended and the replacement tunnel client has connected. The alternative is "Apply a change with no gap on Docker Compose", a separate procedure with its own conditions. Where those conditions aren't met, the change is deployed with the gap.